**The Claude Code sandbox and `.claude` files in added directories**

Claude Code's sandbox refuses sandboxed writes to `.claude` settings, skills, agents, commands and hooks. Version 2.1.325 (November 13, 2026) extended that refusal from the launch folder to added directories as well. That release also gave Claude a note for cases where a sandboxed `git checkout`, `git stash` or autostash pull cannot update protected files, such as those in `.claude`.